**The Engineering plugin for Claude: an overview**

Engineering is a plugin in the Claude plugin marketplace, listed at claude.com/marketplace/plugins/engineering. Its stated purpose is to streamline engineering workflows, and the listing names five of them: standups, code review, architecture decisions, incident response, and technical documentation. The listing page carries an "Add to Claude" link.

On the question of setup, the listing says that the plugin "Works with your existing tools or standalone." By that account, a team can use it together with the tools it already has, or use it on its own.

Two of the five workflows show the range of the plugin, one concerning a single code change and the other the structure of a whole system.

*Code review* is the practice of examining a proposed code change before it is accepted. Such a change is commonly submitted as a pull request. The listing's example prompt for this use is:

> "Review this pull request and flag potential issues with error handling and performance"

The request names the thing to examine and two kinds of problem to look for.

*Architecture decisions* are choices about how a system is structured. Teams often write them down in an ADR, short for architecture decision record. For this use the listing offers:

> "Draft an ADR for migrating our monolith to microservices"

A monolith is an application built as one unit, and microservices are a set of smaller, separate services. The prompt asks for a draft document about moving from the first design to the second.